The Socket plugin, a Model Context Protocol (MCP) server for scanning dependencies, reports its results as numbers. According to its listing in the Claude marketplace, a single command makes Claude return detailed security scores from 0 to 100 across "five critical dimensions." The listing says these scores help users make informed decisions and avoid risky dependencies before those dependencies reach production.